**If my Claude Code plugin has a skill people run as a slash command, I should write the body as a how-to guide for the person typing it, correct?**

No. The `/plugin-dev:create-plugin` command in the plugin-dev plugin says that for user-invoked skills, meaning slash commands, you "write instructions FOR Claude (not TO user)". The text is addressed to Claude even though a person invokes it. The command also names the frontmatter that such a skill should carry in its SKILL.md: `description`, `argument-hint` and `allowed-tools`. This guidance is part of Phase 5, where the workflow implements the plugin's components.